Lena teaches shell scripting and often hands Claude Code snippets that contain dollar signs. She worries that passing text like `$1` or `$ARGUMENTS` to one of her skills will set off a second round of replacement, so she has been rewording her input to avoid those tokens.

For argument placeholders, the rewording is unnecessary. When an argument value passed to a Claude Code skill contains text such as `$1` or `$ARGUMENTS`, Claude Code inserts it as literal text and doesn't expand it. Suppose a skill's body contains `Summarize $0`, where `$0` stands for the first argument, and she runs:

```text
/summarize "$ARGUMENTS from yesterday"
```

Claude receives `Summarize $ARGUMENTS from yesterday`.

One category behaves differently. Claude Code still replaces `${CLAUDE_*}` variables, such as `${CLAUDE_SKILL_DIR}` for the directory holding the skill's `SKILL.md`, after it inserts the arguments.